**Q: We have internal tooling that mints Google access tokens. Is there a way to plug it into Claude Desktop on 3P for Claude Models on Google Cloud (Anthropic managed)?**

There is: the helper script method. A helper script is an executable that you install on each device and that prints a Google access token. Once it is in place, open **Developer > Configure Third-Party Inference…**, set **Credential kind** to **Helper script**, and enter the absolute path to the executable. This method suits organizations whose own tooling obtains the tokens. It also differs from the other three methods in that Claude Desktop finds the models itself, so you don't have to list them.